`max_wait_seconds` is a field in the wait tool's declaration for async tools on the Claude Messages API. The wait tool is what Claude calls when it has nothing else to do or say until a slow tool's result arrives, and it is listed in `tools` beside your custom tools. The API passes the `max_wait_seconds` value on to Claude but measures no timeout. Applying the limit to each wait is the job of your application code.

```python
tools = [
    {
        "name": "run_tests",
        "description": "Run the test suite of one package. A run takes minutes.",
        "input_schema": {"type": "object", "properties": {"package": {"type": "string"}}, "required": ["package"]},
    },
    {"type": "wait_20261101", "name": "wait", "max_wait_seconds": 600},
]
```